**Claude Code settings files for hooks**

Claude Code hooks (shell commands that run automatically on session events) live in JSON settings files at three levels:

- `.claude/settings.json` inside the repository holds project-level hooks, which can be shared with a team.
- `~/.claude/settings.json` holds user-level hooks, which apply across all of a user's projects.
- `.claude/settings.local.json` holds local project hooks, for personal configuration not meant to be committed.

Project-level settings take precedence over user-level settings. Enterprise-managed policy settings are also available for organizational control.